**Two async side effects of a `compaction` block**

A `compaction` block, which carries the summary from compaction at a token threshold, interacts with async tools on the Claude Messages API in two ways. For prompt caching: when a response ends at the block and a late result (a result delivered after the call's first one) comes right after it, the cache can be invalidated from the call's latest pre-block result onward. For preserved thinking: dropping or editing a call that was still running at the summary, or its latest result before the summary, can fail the prefix check.